A copy of the `--state` file is what makes it safe to return to an earlier `axt-verify` release, Anthropic's verifier for the Access Transparency transparency log (beta). Make the copy before the newer release runs for the first time, and hand that copy to the earlier release if you go back. Never give an earlier release a state file that a newer one has saved: it reports every event that was waiting for a checkpoint as a verification failure.